**Q: What's actually inside zoom_sdk_dotnet_wrap.dll? Is it all managed code?**

No, it mixes managed and native code. The SDK wrappers guide in the Zoom plugin, a partner-built Claude plugin in Anthropic's knowledge-work-plugins repository, describes `zoom_sdk_dotnet_wrap.dll` as the C++/CLI wrapper layer between a C# application and the native Zoom SDK on Windows, and lists three kinds of content. First come managed ref classes, which use `^` handles. Second are native C++ classes, which do the calling into the Zoom SDK. Third is event bridging, which runs from `std::bind` on the native side to C# delegates on the managed side, so that SDK callbacks reach the C# application.